**Pairing session: looking for `until_done()` in Java**

Two developers are adding Claude to a Java service with the tool runner, the beta helper in Anthropic's SDKs that runs tools and continues the conversation automatically.

**Priya:** In Python I would call `runner.until_done()`. What is the Java method?

**Marek:** There isn't one. Anthropic's Java SDK has no such shortcut. You iterate over the `BetaToolRunner` until nothing is left and remember the last `BetaMessage`. `getWeather` and `calculateSum` below are our two `BetaRunnableTool` objects.

```java
AnthropicClient client = AnthropicOkHttpClient.fromEnv();

BetaToolRunner runner = client.beta()
    .messages()
    .toolRunner(MessageCreateParams.builder()
        .model(Model.CLAUDE_OPUS_5_6)
        .maxTokens(1024)
        .addUserMessage("How warm is Lisbon today? Also, what's 60 + 12?")
        .addTool(getWeather)
        .addTool(calculateSum)
        .build());

BetaMessage finalMessage = null;
for (BetaMessage message : runner) {
    finalMessage = message;
}
for (BetaContentBlock block : finalMessage.content()) {
    block.text().ifPresent(textBlock -> IO.println(textBlock.text()));
}
```

**Priya:** The first loop has no exit test. What ends it?

**Marek:** The runner stops once Claude sends a message without a tool use. It also stops at the iteration cap, which Java spells `.maxIterations()`, but only if we set one. We haven't here. And we could add a `break` on any pass.

**Priya:** And the second loop?

**Marek:** It walks the content blocks of the last message. `block.text().ifPresent(...)` prints a block only when it is text.

**Priya:** Is Java the only SDK that departs from the single final message call?

**Marek:** Ruby departs too, in another direction. It does have a method, `runner.run_until_finished`, but that returns all the messages rather than one final message.